**curl example for fetching a federation issuer?**

Just need something to run against the Claude API.

**Answer:** This calls the beta Get Federation Issuer endpoint, which returns a registered external OIDC identity provider:

```bash
curl https://api.anthropic.com/v1/organizations/federation_issuers/$FEDERATION_ISSUER_ID \
    -H 'anthropic-version: 2026-10-21' \
    -H "Authorization: Bearer $ANTHROPIC_API_KEY"
```

Set `FEDERATION_ISSUER_ID` to the issuer's `fdis_...` ID. Don't let the other variable's name mislead you: the bearer value in `ANTHROPIC_API_KEY` has to be an OAuth access token with the `org:admin` scope. You get one from `ant auth login --scope org:admin` or a workload identity federation rule. Admin API keys are not accepted here.